**The Claude Desktop .pkg link now shows a version above 7.37095.0. I understood that to be the only requirement, so can I roll it out over our existing Mac installs today?**

That's one of two conditions. The version served by the download link, `https://claude.ai/api/desktop/darwin/universal/pkg/latest/redirect`, must be 7.37095.0 or later, and it must also be at least as new as the Claude Desktop already on the Mac. If a Mac in your third-party (3P) deployment runs something newer than the link serves, wait until the link catches up. Deploying early changes nothing on that Mac: macOS keeps the newer app and reports a successful install anyway. The served version appears in the `Location` header of a `GET` request that doesn't follow the redirect.